The head of a small immunology group is writing an analysis plan. His samples come from several experiments, some cells have only expression data, others have only chromatin accessibility data, and he needs to know whether a single method can cope with all of it.

The MultiVI reference in the scvi-tools skill of Anthropic's bio-research plugin lists four things that MultiVI, a deep generative model for paired RNA-seq and ATAC-seq data, does:

- It learns a joint latent representation across the RNA and ATAC modalities.
- It handles missing modalities, meaning RNA-only or ATAC-only cells.
- It enables batch correction across experiments.
- It supports imputation of missing modalities.

Each item meets a part of his plan. Batch correction addresses the separate experiments, handling of missing modalities keeps the single-readout cells in the analysis, and imputation estimates the readout those cells lack.